**Four misconceptions about unattended hill-climbing runs**

`/claude-api hillclimb` can run rounds with nobody watching: an agent changes a Claude-powered app, launches the eval runner, and reads the score. The eval scaffold adds a harness-integrity gate, in which the runner hashes its harness files and compares the result with a recorded hash. The following beliefs about this setup are wrong.

**"The gate sandboxes the agent."** It is a change detector, layered on top of the session allowlist entry for the runner command, and it is not a second boundary. An agent that can already write anywhere the user can write is beyond its power to stop. Keeping the allowlist scoped to the one runner command is what provides that protection.

**"Exit code 2 means the eval crashed."** From the gate, it means that the current hash differs from the one last recorded with `--approve-harness`. A round touched a listed harness file, either by accident or because the analyzer subagent proposed it, and the next run is held until the user has seen the diff and said OK.

**"The agent can clear the block by re-approving."** The `--approve-harness` flag sets the reference hash for future runs, and it is reserved for the user. An unattended round never passes it.

**"A background command runs until it finishes."** A `Bash` call with `run_in_background: true` and no `timeout` may be stopped at the 30-minute mark. Supply a `timeout` that spans the whole eval, normally 7200000 ms at most. A runner stopped at its limit is re-launched with the same command, which resumes the run.